Signature handling matters for any Claude API application that streams thinking summaries over several turns. A thinking block, the response block that holds the summary of Claude's reasoning, also has a signature, and that signature streams last. A loop that prints only the `thinking_delta` (summary) and `text_delta` (answer) pieces is enough for display. To continue the conversation, the application should build the final message with the SDK's helper, which keeps the signature.